Malik starts on Monday as a marketing coordinator at a home goods company, and his manager already has a queue of copy waiting. The usual way to learn how the company talks is to sit beside senior colleagues for several weeks, and the queue will not wait that long.

New hire onboarding is one of the use cases named in the Claude marketplace listing for the Brand Voice plugin. The listing describes a new sales or marketing hire who needs to start producing content immediately. Instead of shadowing senior teammates for weeks to absorb the brand voice, the hire uses Brand Voice to generate on-brand content from day one. The reason the listing gives is that "Claude already knows how the company sounds." The plugin's `/enforce-voice` command is the one that applies brand guidelines to content creation.